**Q: I hit my claude.ai usage limit in the middle of a long refactor in Claude Code. Do I have to sit around and nudge the session awake once the limit resets?**

Not since version 2.1.234, released August 17, 2026. That release made Claude Code continue your session automatically when a claude.ai usage limit resets, so you no longer had to restart the work by hand at that moment.

Some people would rather decide for themselves when the session picks up again. To do that, open `/config` and turn off the option labeled "Continue automatically at usage limit". If you aren't sure whether your install includes the change, run `claude --version` and look for 2.1.234 or later.